A remote MCP server's connection instructions apply to that one server, and the company that provides the server supplies them. Remote MCP servers give Claude remote access to services and tools through the MCP protocol, and developers on the Claude API connect to them with the Anthropic MCP connector API. A developer follows the company's instructions after reviewing the server's documentation and securing the necessary authentication credentials. Users should connect only to servers they trust, having reviewed security practices and terms.